Running a pipeline, navigating scientific databases, orchestrating cluster jobs and remembering an earlier session are tasks that, in Anthropic's account, general AI assistants typically can't perform, even though they can talk and write about science. The product Anthropic contrasts with them is Claude Science. It stores a record of how each result was made (its provenance), produces interactive artifacts and looks after compute environments.